**`Author name cannot be empty` and the control-character Errors**

`Author name cannot be empty` is the Error that Claude Code's `claude plugin validate` prints when `owner.name` in `marketplace.json` is an empty value. Two other Errors concern hidden characters: `Marketplace name cannot contain control or bidirectional-formatting characters` refers to the top-level `name`, and `Plugin name cannot contain control or bidirectional-formatting characters` refers to `plugins[i].name`. A control character is something like an escape or a newline.

```json
{ "name": "my-marketplace", "owner": { "name": "Platform Team" } }
```